**I know our leaked Admin API key was used against the Admin API, but my Activity Feed search shows none of those calls. I'm passing `activity_types[]=compliance_api_accessed`. What am I missing?**

That filter is what hides them. The Claude Compliance API's Activity Feed records an Admin API key's calls to the Admin API under other activity types. Query again without the filter, then keep the activities whose `actor.type` is `admin_api_key_actor` and whose `actor.admin_api_key_id` matches the key. In Python, with `activities` holding the unfiltered results:

```python
admin_calls = [
    a for a in activities
    if a["actor"]["type"] == "admin_api_key_actor"
    and a["actor"]["admin_api_key_id"] == admin_key_id
]
```

Set `admin_key_id` carefully. This ID has a different prefix from the key's `api_key_id`, so comparing against the `api_key_id` value won't match.